**Does "Expected monthly spend" need cents, and what belongs in the big text box?**

*My spreadsheet says $7,412.60, and honestly that's a guess. This is the Request higher limits form for Claude Models on Google Cloud (Anthropic managed).*

Drop the cents. **Expected monthly spend** takes a whole number of US dollars, and since rough estimates are fine for the form's numbers, 7400 works.

The field labeled **What are you building, and why do you need higher limits?** can carry three things:

* Your use case and the reason the current limits fall short
* Separate token figures for any selected model whose needs differ from what you entered under **Peak tokens per minute**
* A request for a higher monthly spend cap, if you need one